For a weekend film festival, a Java developer wants to give a subtitle-polishing tool a credential for Claude Platform on AWS that lasts from Friday evening to Sunday night, without creating a permanent key.

A short-term API key is the non-permanent option, but one token cannot span the weekend. AWS publishes token-generator libraries for JavaScript, Python, and Java. Each reads AWS credentials through the standard provider chain and returns a token that is sent as `Authorization: Bearer <token>`.

The lifetime defaults to 12 hours and is capped by whichever is shortest: the requested duration, the expiry of the AWS credentials, or 12 hours. Asking for 48 hours therefore yields 12 at most, and credentials that expire in 2 hours limit the token to 2. The SDK doesn't refresh these keys, so the developer generates a new token and a new client at each expiry.